**Command that adds an ECDSA key to a server reached with a DSA key**

```powershell
cat ~/.ssh/id_ecdsa.pub | ssh -o PubkeyAcceptedKeyTypes=+ssh-dss <host> "(echo; cat) >> .ssh/authorized_keys"
```

This command adds a new ECDSA key to a Linux or macOS server for Claude Desktop SSH. Run it for each such server that you reach with the DSA key, in PowerShell if your computer runs Windows. Replace `<host>` with the connection's **SSH host** value. When the connection has an **SSH port** value, put `-p <port>` before the host. A Windows server needs a different step: add the line in `id_ecdsa.pub` to the account's `authorized_keys` file.